**Which computer members can be overridden**

Overrides for the computer tool family in Claude's beta Messages API are addressed by member name. The click members are `left_click`, `right_click`, `middle_click`, `double_click`, `triple_click` and `left_click_drag`. Other mouse-related names are `left_mouse_down`, `left_mouse_up`, `mouse_move`, `cursor_position` and `scroll`. The names `type`, `key` and `hold_key` relate to the keyboard, and `screenshot`, `zoom` and `wait` finish the list. All 17 are keys of `configs` on the computer toolset, `computer_toolset_20260801`.

```json
{
  "type": "computer_toolset_20260801",
  "configs": { "scroll": null, "zoom": { "enabled": true } }
}
```